# Questions and Answers: Running a Zoom Meeting Bot in Docker

*These answers reflect the `meeting-sdk/linux` skill in the partner-built Zoom plugin for Claude, found in anthropics/knowledge-work-plugins.*

**Can the Zoom Meeting SDK for Linux run without a graphical interface?**
Yes. The skill presents it as a C++ library optimized for headless server environments, which means that no GUI is required. This makes it suitable for Docker and for cloud deployment.

**Which distributions have ready-made Dockerfiles?**
Pre-configured Dockerfiles exist for CentOS and Ubuntu.

**How is audio handled in a headless environment?**
The SDK integrates with PulseAudio, which provides virtual audio devices. For Docker audio issues, the skill links to the PulseAudio setup in `references/linux-reference.md`.

**How are SDK events processed?**
A GLib event loop performs asynchronous event handling for callbacks.

**Is there sample code to start from?**
Zoom has two sample repositories on GitHub that the skill links to. The headless sample is `zoom/meetingsdk-headless-linux-sample`, and the raw recording sample is `zoom/meetingsdk-linux-raw-recording-sample`. Official documentation is at https://developers.zoom.us/docs/meeting-sdk/linux/.

**Which phrases are listed as triggers for this skill?**
Two of them concern container and audio setup directly: "zoom docker bot" and "pulseaudio zoom". Others include "linux meeting bot", "headless zoom bot", "zoom raw recording linux", "meeting transcription bot" and "meeting sdk raw data". The skill's front matter also marks it `user-invocable: false`.